**Q: I'm new to this. I'm an existing Claude Max subscriber, so does the cloud sessions credit just show up in my account, and can I save it for later?**

You have to claim it, and there are two deadlines. The one-time credit for Claude Code cloud sessions, which Anthropic offered to existing Pro and Max subscribers, must be claimed by October 7, 2026. You can do that at claude.ai/code/claim-credit, or by entering this command in the CLI (command-line interface):

```
/claim-credit
```

Saving it works only up to a point, because the credits expire November 4, 2026. The October date is the cutoff for claiming, and the November date is when the credits expire. Terms apply.